# A conversation about archiving, between two operators

Noor was teaching Teo to run their self-hosted Claude Managed Agents server. An agent was paused, and one of its sessions had a failed model call at the end of its history.

"What happens to that failed call when we unpause?" Teo asked.

"The next message can make the server repeat it," Noor said. "The same goes for a call that came back empty. The agent can then call tools before it reads our message. A tool result that arrives late or twice can restart a failed call too."

"So we archive the session?"

"Archiving prevents both. It also stops an interrupted tool call from being repeated, and it's one way to deal with outdated tools. A session keeps the tools it started with, so after changing the agent's tools we either update that session's tools at `paused` or archive it."

"What does it cost?"

"There's no undo, and the session can lose `/workspace` at the stack's next check, which can come at once. The order is all the sandbox stop steps, then copying the files, then archiving. I set this pause as an administrator, so with the built-in roles only an administrator can archive during it."

"And if we keep the session?"

"Then our applications and our own workers stay off until we've ended those turns after the unpause."

Teo asked about a session that sits at its budget once the agent is active again. Noor explained that raising or removing the budget can let that turn continue. If it mustn't, they would copy the files and archive the session, with no new pause needed and the same permanence and risk to `/workspace`.